The `inline` JWKS mode of Claude API Workload Identity Federation (WIF) stores a pasted copy of a Kubernetes cluster's keys on the federation issuer, and updating that copy is your responsibility. Once the cluster rotates its service account signing key, the copy is outdated. Token exchanges then fail with a signature error, and they keep failing until you push the new JWKS. Rotation is rare and typically comes only with cluster upgrades. The current keys come from inside the cluster:

```bash
kubectl get --raw /openid/v1/jwks
```